# How Claude Code Security activities record authorization

The Compliance API's activity feed, `GET /v1/compliance/activities`, names the `actor` behind each change. Several Claude Code Security activities add an optional field, `access_via`, which records how that actor was authorized to make the change. It takes one of six values:

| Value | The actor's authorization |
|---|---|
| `"owner"` | The actor owns the scan project. |
| `"member"` | The actor was added to the project individually. |
| `"organization_share"` | The project is shared with the actor's organization. |
| `"organization_admin"` | The actor administers the organization's security scanning. |
| `"organization_capability"` | The actor used one of the organization's all-projects capabilities, such as "Manage all projects", which apply to every project in their workspace. |
| `"unspecified"` | The sixth permitted value. |

Three activity types show how the field is used.

On `claude_code_security_scan_project_updated`, the field is absent when no project relationship was involved, which covers the project's creation and automated changes. Events recorded before the field was introduced omit it as well.

The `claude_code_security_scan_project_visibility_updated` activity (the `ClaudeCodeSecurityScanProjectVisibilityUpdated` object) is written when a scan project is shared with the organization or made private. Next to its optional `access_via`, it carries `scan_project_id` and an `action` of `"shared"`, `"unshared"` or `"unspecified"`.

The `claude_code_security_vulnerability_fix_session_created` activity marks the creation of a Claude Code remediation session for a vulnerability finding. It identifies the scan that the finding belongs to by its tagged ID in `scan_id`, and the new session in `session_id`. Its `access_via` is missing when no project relationship was involved, and also on events older than the field.

A missing `access_via` on those project-update and fix-session events therefore has two possible causes: no project relationship, or an event that predates the field.